**SHA-256, URL-safe base64, no padding**

Three transformations turn a PKCE code verifier (your back end's random secret for one approval) into the value that Linked billing's pushed authorization request sends to `auth.claude.com`: hash with SHA-256, encode with URL-safe base64, remove the `=` padding. This Python helper applies them for the Claude Platform OAuth beta:

```python
import base64
import hashlib


def make_challenge(code_verifier: str) -> str:
    digest = hashlib.sha256(code_verifier.encode()).digest()
    return base64.urlsafe_b64encode(digest).rstrip(b"=").decode()
```

The result goes in `code_challenge`, accompanied by `"code_challenge_method": "S256"`.